A solar panel installer deploys its Claude Enterprise MCP tunnel with Kustomize under the install name `field-tools`. During a leak response, the engineer meets commands written for Helm, such as this one, which prints the connect token Secret that each pod reads:

```bash
kubectl -n mcp-tunnel get pods -l app.kubernetes.io/instance=mcp-tunnel,app.kubernetes.io/component=gateway \
  -o jsonpath='{..env[?(@.name=="TUNNEL_TOKEN")].valueFrom.secretKeyRef.name}'
```

A few defaults hold unless a step says otherwise. Installs managed with Argo CD or `kubectl apply`, Kustomize included, follow the Helm instructions wherever their tool has none of its own. Helm commands assume `values.yaml` and the name `mcp-tunnel`, and an install with another name uses that name in each of its steps and commands, so this engineer writes `field-tools` in place of `mcp-tunnel`. On Docker Compose, commands run in the install's deployment directory.